Shift schedules for a warehouse chain are drafted by a tool that runs on Claude Models on Google Cloud (Anthropic managed). Its developer wants a warning if someone turns off the company's encryption key, and needs to know whose inbox to watch.

The key is a customer-managed key (CMEK), which the customer holds in its own key management service and Anthropic uses to encrypt data; access comes through Enterprise Frontier Safeguards (beta) or Enterprise Data Controls. When one is revoked or disabled on Claude Platform, Anthropic usually emails the organization members who can manage encryption keys. Two offerings differ: on Claude Models on Google Cloud (Anthropic managed) and on Claude Platform on AWS, Anthropic instead usually emails the person who completed the organization's setup.

For this tool, the inbox to watch belongs to whoever did the setup. The email is usual, not guaranteed.